Optilogic appears in the Claude Marketplace under the description "AI-driven supply chain design and decision intelligence." The listing connects Claude to the Optilogic platform. By the listing's account, that platform handles two kinds of work: tactical decisions inside the supply chain a company already operates, and the design of the supply chain it will need in the future.